**The total of a report by project or project tag**

The total for a Usage and Cost Analytics API report by project or project tag (beta) comes from the same request with its group-by values left out. A difference in the last few decimal places is rounding. For a larger one, check in this order:

1. Confirm that you added the rows with no project or no tag value.
2. Compare the `data_refreshed_at` timestamps of the report and the total. If they differ, send both again.
3. If they match, confirm that you read every page.
4. If you did, send both requests again, because results can change between pages.